**`user.interrupt` before archiving a running thread (Python SDK)**

`user.interrupt` is the event that stops a running Claude Managed Agents (beta) session thread so it can be archived, since archiving works only on an `idle` thread. Name the thread in `session_thread_id`; omitting that field interrupts every non-archived thread, the primary included. Then archive:

```python
client.beta.sessions.events.send(
    session.id,
    events=[{"type": "user.interrupt", "session_thread_id": thread.id}],
)
archived = client.beta.sessions.threads.archive(thread.id, session_id=session.id)
print(archived.status, archived.archived_at)
```

An interrupt naming a workflow run's thread stops nothing.